When a flashcard app's Claude Haiku 5.5 calls get throttled during exam week, a home-made fallback resends them with the processing location flipped from US-only to anywhere. The developer expected a fresh allowance on the second try, yet the resent calls are throttled too.

The flipped setting is `inference_geo`, the Messages API parameter that selects where inference runs. It has only two values, `"us"` and `"global"`, and Claude API rate limits are shared across all geos. Requests of both kinds count against the same limits, so changing the value opens no second pool.

The fallback should go, and the app should pace its total traffic as one stream. `inference_geo` remains the right tool for choosing location: `"global"` at standard pricing, or `"us"` at 1.1x on Claude 4.6 and later models.